An SDK or CLI running in a Claude Managed Agents (beta) sandbox can authenticate with a key it never actually holds. It reads its environment variable, gets an opaque placeholder, and puts that string in the request. As the request leaves, Anthropic swaps in the true secret, but only within headers and body and only for the hosts the credential allows. The client must send the value verbatim for this to work. The vault credential type behind the behavior is `environment_variable`.